`inferenceBedrockServiceTier` is an enum MDM key that sets the Bedrock service tier for Claude Desktop. Claude Desktop v1.5186.0 added it on 2026-04-28 with two values, `flex` and `priority`. The MDM name applies to plist or registry deployment, and the JSON equivalent for local-file or bootstrap remote configuration is `serviceTier` directly under `inference`:

```json
{
  "inference": {
    "serviceTier": "<flex|priority>"
  }
}
```